**Two analysts, two meanings of "strong"**

A research manager asked Claude to pick out retailers with "strong performance." The list leaned toward fast growers, while he had been thinking of steady cash generators. A colleague reading the same prompt said she would have meant something else again.

Terms like "good companies" or "strong performance" mean different things to different analysts, so a financial prompt to Claude built on them can return results that don't match the asker's criteria. The solution is to define the criteria explicitly with quantitative thresholds. The manager should decide which metrics express "strong" for him and put a number or condition on each, for example positive free cash flow and revenue growth above 5%, then write those conditions into the prompt in place of the adjective.